**Surely I can just overwrite the system prompt or repin `inference_geo` on a session that's idle?**

Being idle doesn't unlock either one. In Claude Managed Agents, a session's model configuration, including its `inference_geo` pin, and its configured `system` field are fixed for the session's lifetime. To run with a different `model` or `system` than the agent has, pass `agent_with_overrides` when you create the session.

For instructions that come up later, there is another route: send a `system.message` event between turns. It appends system-level context to the session, while the configured `system` field stays as it was. For example, you could tell the agent between turns that the project's release branch has changed.